`error=access_denied` is what your authorization server sends to Claude when a person declines on your permission screen during connector sign-up with Claude, a beta feature of Claude Platform. The permission screen is the page where someone sees which OAuth client, such as Claude, is asking for access to their account with you. Build the redirect from Claude's saved authorization request: send the browser to its `redirect_uri` and include its `state`.